**Finding which plugin subcommands work inside a Claude Code session**

Not every plugin operation is available from within an interactive Claude Code terminal session. Updating a plugin, for instance, is done from your shell with `claude plugin`, because `/plugin` has no `update` subcommand. The in-session commands that act on a plugin accept its bare `name` or the form `name@marketplace`. To see the in-session subcommands printed inline, users on Claude Code v2.1.337 or later can type `/plugin help`.

```text
/plugin help
```